**How to put the commerce-agents morning digest on a schedule**

`run_morning_digest.py`, in Anthropic's commerce-agents repository, asks the merchant agent what needs attention today and needs no operator. These steps follow the advice in the scheduled-digest README.

1. **Pick a job runner.** Any runner will do. Set the job to fire on the store's morning schedule.

2. **Supply the credential from the runner's secret store.** The runtime's default client looks for `ANTHROPIC_API_KEY` or `ANTHROPIC_AUTH_TOKEN`.

3. **Run the script with `--out`.** It always prints the agent's reply and the `present_digest` payload. The option additionally writes a JSON file with the full result: prompt, text, digest and other components.

   ```bash
   python merchant-agent/managed-agents/scheduled-digest/run_morning_digest.py --out digest.json
   ```

4. **Keep that file as the job's artifact.** In the command above, the artifact is `digest.json`.

5. **Let the exit status drive retries.** Status 2 says that no credential worked. Status 1 covers every other failure.

6. **Route the two outputs to different audiences.** The README recommends sending the `digest` field to systems and the text to people. Some digest items arrive with more attached: if a tool returned an item's `ref_id` during the turn, `enrich_digest` gives the item the matching listing or change record.